**Timeline: one project through an upgrade, as Claude usage and cost reports see it**

This timeline follows a project called Atlas in reports from the usage and cost endpoints (beta, header `analytics-usage-cost-2026-08-24`).

**September 2026.** Atlas is a classic project, which bundles chats. Its ID starts with `claude_proj_`, and its `team` tag is `search`.

**October 2026.** Atlas is upgraded. The upgrade creates a project with its own `chan_` ID, and the classic project keeps the ID it had. A report grouped by `claude_project_id` can now list Atlas twice, and a `claude_project_ids` filter needs both IDs to cover it.

The report by `team` depends on what the upgrade did with tags. Had it copied them, usage from both IDs would fall under `search` until the tag changed on one ID. In this case it didn't copy them.

**November 10, 2026.** Someone sets `team` on the `chan_` ID. Usage under that ID from before the tag was set has no tag value.

**November 20, 2026.** Two sessions with earlier unassigned usage join Atlas, one under each ID. Because their usage predates December 15, 2026 (UTC), a report can list it under the project that the session had when the data was last calculated. That holds only for a project ID starting with `claude_proj_`. The session under the `chan_` ID has its earlier usage in the rows with no project.

**Later.** November's split by project is calculated again. Unassigned usage from before the cutoff can then enter a project for the first time, move to a different project, or land in the rows with no project. Whatever moves takes the tag value that its new project had when the usage occurred, so the `search` total for November can change.